**What stops some other company on Claude Platform on AWS from using my KMS key, given the principal name looks generic?**

The `aws:SourceArn` condition does that job. Every organization on Claude Platform on AWS shares the service principal `aws-external-anthropic.amazonaws.com`, so a key policy for customer-managed encryption keys (CMEK) limits the principal's access to workspaces in your organization's AWS account:

```json
"ArnLike": {
  "aws:SourceArn": "arn:aws:aws-external-anthropic:*:<AWS_ACCOUNT_ID>:workspace/*"
}
```

Keep this condition on both service principal statements, the one for `kms:Encrypt`, `kms:Decrypt` and `kms:GenerateDataKey` and the one for `kms:DescribeKey`.

Two other restrictions should stay out of the policy. Don't add `aws:SourceAccount`, because Anthropic's calls to your key send only the source ARN. Don't use IP-based restrictions either.